An insurance-quote chatbot has grown, and the operations lead wants the company's administrative chores on Claude Platform scripted in Rust like everything else. The developer has the `anthropic` crate installed for sending messages and is about to write raw HTTP calls for the administrative side.

Those calls belong to the Admin API, and the Anthropic Rust SDK covers it. Support is added by a Cargo feature, an optional part of the crate that a project switches on. The feature's name is `admin`, and the developer enables it in the scripting project:

```bash
cargo add anthropic --features admin
```

For the crate's reference material, the place to look is https://docs.rs/anthropic. One condition applies to these scripts as it does to the chatbot: the Rust SDK is in beta, and breaking changes can arrive in minor releases before version 1.0.